To start a self-hosted worker only when a Claude Managed Agents (beta) session begins a run, three pieces have to be in place: a subscription, a key, and a handler. The subscription is made in the Claude Console, where an endpoint is registered for `session.status_run_started` events. The key is the webhook signing key, exported on the handler host so that payloads can be verified. The handler is your code, built on the Python, TypeScript, or Go SDK, which launches the worker on that event. Together these make up the webhook-triggered deployment pattern.